Which Python processes are running, and how much disk and memory is in use? Claude can find out by requesting `ps aux | grep python` for the first question and `df -h && free -m` for the second. When a directory needs to join the path, it can request `export PATH=$PATH:/new/path && echo $PATH`. The developer's application executes these system tasks for the bash tool in the Claude API.